A team lead reviews prompts written by junior engineers and keeps leaving the unhelpful comment "too vague." She wants a concrete test she can hand them.

Clear and direct prompting, from the Claude Academy course "Claude with Amazon Bedrock," supplies one. A good opening line tells Claude what action to take, what to create, and the key constraints. The course's meal-plan prompt shows all three:

"Generate a one-day meal plan for an athlete that meets their dietary restrictions."

- Action: generate.
- Output: a meal plan.
- Constraints: one day, for an athlete, considering restrictions.

Her engineers can hold their own first lines against that breakdown. The weak starting point of the same example, "What should this person eat?", is a question that names neither a meal plan nor a one-day limit nor an athlete.